Amara, a backend developer at an insurance-software firm, sees a folder full of deployment code, changes into it and prepares to build the container image from there. A teammate stops her: the agent's own code sits one level up, outside that folder.

In the Claude Cookbook notebook "Hosting your agent" (May 22, 2026), the build context, meaning the directory that Docker copies files from, is `claude_agent_sdk/` and not `hosting/`. The image needs `research_agent/` and `utils/` as well as the hosting files. From `claude_agent_sdk/`, she runs:

```bash
docker build -f hosting/Dockerfile -t research-agent .
```

The `-f` flag points at the Dockerfile inside `hosting/`, and the final dot makes the current directory the context. The resulting `research-agent` image packages the Python agent, the Claude Agent SDK, and the Claude Code CLI that the SDK drives under the hood.